**Two settings that are easy to break in Daily brief**

A Claude Managed Agents budget amount is counted in cents and has to be a quoted string, so `"500"` stands for $5. Breaking that rule in the Daily brief quickstart produces `400 invalid value for string field amount`. The environment has a fragile line of its own: `environment.yaml` must keep `allow_mcp_servers: true`. If it goes missing, the run reports `mcp_egress_blocked_error` as it starts.